A wedding planner app reaches its task board through an MCP server. Its custom tools enforce their input shapes and restrict who may call them, and the developer wants identical settings on the task board's entry in the `tools` array.

Those two settings don't carry over. The MCP connector in the Claude API uses a tool entry of type `mcp_toolset`, which supports neither `strict` (names and inputs follow the tool definitions) nor `allowed_callers` (limits on which callers can call a tool). Both must stay off that entry.

Two other properties do apply. `cache_control` sets a prompt-cache breakpoint at the entry:

```json
"cache_control": { "type": "ephemeral" }
```

`defer_loading`, for on-demand loading, is handled through the MCP toolset configuration. The connector also needs a beta header that your platform accepts: `mcp-client-2026-11-21`, `mcp-client-2026-09-15` or `mcp-client-2025-11-20`.